So that front-end work can continue offline, a developer of a sports-league scheduling tool is writing a fake server that imitates the calls her app makes about individual subagents. She wants to know how many routes to stub and which verbs they take.

In Claude Managed Agents (beta) those calls are the session thread endpoints; threads are per-subagent event streams in multiagent sessions. There are five operations, four on `GET` and one on `POST`:

```
GET  /v1/sessions/{session_id}/threads                      ListThreads
GET  /v1/sessions/{session_id}/threads/{thread_id}          GetThread
GET  /v1/sessions/{session_id}/threads/{thread_id}/events   ListThreadEvents
GET  /v1/sessions/{session_id}/threads/{thread_id}/stream   StreamThreadEvents
POST /v1/sessions/{session_id}/threads/{thread_id}/archive  ArchiveThread
```

Both list stubs should imitate paginated results, and the stream stub should speak server-sent events (SSE). Against the real API, each route requires the `anthropic-beta: managed-agents-2026-04-01` header.